**So RAINN uses Claude, but a survivor who reaches out isn't screened by a chatbot first. Correct?**

Correct, according to RAINN's CTO. William Bondurant said that RAINN (the Rape, Abuse & Incest National Network) has been clear that AI is not going in front of the survivor, and that the organization is not putting up a bot to triage people. He described RAINN's mission as putting a survivor in contact with a trained human. Claude's place is defined relative to that goal: "Everything Claude does at RAINN is on the way to that connection, not in place of it." RAINN's engineers use Claude Code to build the infrastructure for crisis support, while the support itself stays fully human.